Reviewing more independent files than fit in one context window is the kind of job where a frontier Claude model can lead without doing all the work itself. It draws up the plan, sends out the pieces, and combines what comes back, while the bulk work is delegated. The pieces must be independent for this to fit, and harder coordination means higher frontier cost. This is the orchestrator strategy, the reverse of the advisor strategy, in which a smaller model runs the loop.